A Claude for Government deployment is a hierarchy with three levels: tenant, organizations, and users. The tenant sits at the top and stands for the agency's overall deployment. Below it are organizations, each a group of users sharing a pool of seats and a set of policies. Users form the bottom level, and each one belongs to no more than one organization at a time.